The Caffeine connector for Claude requires a caffeine.ai account. It treats actions in two ways, according to its Claude marketplace listing. Read-only actions run seamlessly. Anything that creates, changes, or deletes a project always asks first, so the user is consulted before a project in Caffeine, the AI app builder, is made, altered or removed.